**Q: First agent I've built on the Claude API. Why does adding a few more tool round trips slow the task down so much?**

Every model call pays its own time to first token (TTFT), the wait before the response starts arriving. A multi-turn agent pays it again on each trip around the loop, so the number of calls is often the dominant term in a task's latency.

Agent-loop efficiency therefore has two aims: fewer calls, and calls that overlap. For fewer calls, run predictable first tool calls before the first model call, or let tools accept several IDs at once; balance both against the added input tokens. For overlap, run independent subtasks concurrently as separate requests. Check these changes on your eval.